**Q: I'm new to Claude for Financial Advisors. What will I see when I open an estate and tax brief?**

The estate-and-tax-brief skill in Anthropic's Claude for Financial Advisors plugin produces a markdown file with six sections in a fixed order:

1. Executive Summary
2. Since We Last Met
3. Document status
4. Prior-year tax look-back
5. Comparison table
6. Flags

The comparison table sets what the estate plan intends against how each account is actually titled and who its beneficiaries are. The Flags section closes the file with the mismatches that need the advisor's attention, sorted by priority from High through Medium to Low.